**Noticing a late-connecting MCP server's prompts in a TypeScript Agent SDK session**

An MCP server may complete its connection only after a Claude Agent SDK session is underway, and its prompts then enter the command list. Prompts can also drop out of the list. Claude Code reports both movements, provided it is v2.1.281 or newer, with a system message of subtype `"commands_changed"`. This is `SDKCommandsChangedMessage`, the same message used for other mid-session command changes such as newly discovered skills, and its `commands` array should replace whatever list you cached.

```typescript
if (message.type === "system" && message.subtype === "commands_changed") {
  cachedCommands = message.commands;
}
```